**Claude Platform on AWS: eleven models, no Mythos**

For Claude Platform on AWS, the list of models that support the browser and computer use SDK toolsets has eleven entries: Claude Fable 5.2, Claude Fable 5.1, Claude Fable 5, Claude Opus 5.6, Claude Opus 5.5, Claude Opus 5, Claude Opus 4.8, Claude Sonnet 5.6, Claude Sonnet 5.5, Claude Sonnet 5 and Claude Haiku 5.5. These Python and TypeScript classes connect Claude to a browser or desktop and are in beta there through the Messages API. No version of Claude Mythos is included.